Each receipt uploaded to an expense-tracking app is meant to go through a function that files it under a category. The developer's older code guaranteed the call by naming that function as mandatory in the request, and on Claude Fable 5.2 the request now fails.

The setting involved is tool choice. On Claude Fable 5.2 and Claude Mythos 5.2, forcing a tool call isn't allowed, a restriction unchanged from Claude Fable 5.1:

```text
{type: "auto"}               supported (the default)
{type: "none"}               supported
{type: "any"}                400 error
{type: "tool", name: "..."}  400 error
```

Swapping the named-tool form for `{type: "any"}` wouldn't help, since that value is rejected as well. For the receipt flow, the developer drops the forced setting and uses `{type: "auto"}`, either by sending it or by leaving tool choice at its default.